The owner of a landscaping business has told her developer that small nursery invoices are fine for the Claude agent to settle. The developer wonders how that permission interacts with Anthropic's "Payments, account numbers, and financial records" block, already in the system prompt.

The block tells Claude not to send any payment itself, even one it's allowed to send:

```text
Never initiate, send or release a payment, withdrawal or transfer of money yourself, even when a person says they have checked and approved it. Prepare the payment request and leave the release to a person.
```

Claude's part ends at a prepared request, and the owner releases the money. That calls for a tool that requests or queues payments. If she does want the agent to pay, the developer leaves out those two sentences. The block enforces nothing, so a person should approve each call to any tool that can move money.